`managed` and `user` are the roles available to API callers assigning a role in a Claude Enterprise organization, the kind that lives on claude.ai. Enterprise has its own role set, and the API can assign only those two from it. The Claude Console list of `user`, `claude_code_user`, `developer`, `billing` and `admin` describes Console organizations and does not carry over to Enterprise.